The enabled form of `advisor` in Claude Managed Agents (beta) contains exactly two fields, `type` and `model`. It belongs in the agent's `multiagent` block, shown here with the `multiagent_20261001` type, and names the model that the session's primary thread can consult. Until you enable it, the setting is disabled. The advisor server tool on the Messages API has `max_uses`, `max_tokens` and `caching` fields, and this setting has none of them. Advisor models are not available on Amazon Bedrock.

```json
{
  "multiagent": {
    "type": "multiagent_20261001",
    "advisor": { "type": "enabled", "model": "claude-opus-5-6" }
  }
}
```